**`Goal paused`**

`Goal paused` begins the notice that names the cause when Claude Code suspends an active `/goal` completion condition after a failure that a retry would only repeat. Examples are an API rate limit, a claude.ai usage limit, and a hook that ended the turn. The goal stays set. If the session is waiting to continue automatically when a usage limit resets, Claude goes back to the goal at that point. Pausing applies in interactive sessions on Claude Code v2.1.269 or later.